`/ip-legal:fto-triage`, the freedom-to-operate triage skill in Anthropic's claude-for-legal ip-legal plugin, has Claude produce a 1-page brief when the user's role is Non-lawyer. The user brings this brief to an attorney, and it is meant to cut the time the conversation takes. It contains the product description, the jurisdictions in scope, the search that was run along with what wasn't searched, the patents surfaced and their claim-chart first-pass reads (element-by-element comparisons of each claim with the product), the open questions, and three questions to ask the attorney.